Uploading, status and downloading appear in the names of three tools that come with a patent plugin for Claude: `document_upload`, `document_status` and `bulk_download`. The plugin is IP Author, which searches and analyzes IP Author's 183M-publication global patent corpus and US prosecution data. These three are among 19 tools that its Claude marketplace listing gives by name.